### Logging the model name per row

**Asker:** Results table for a Claude eval. Model column filled from my request params. Fine?

**Answer:** That column records what you asked for, which is not necessarily what answered. A provider fallback or a capacity reroute can put a different model behind the request, and a score served by the wrong model measures nothing. Take the value from the `model` field of the API *response* instead. Begin with a smoke case, meaning a single quick trial run, and read what the response reports. Then assert that field on every call in the eval. Documented alias-to-snapshot resolution is the one expected difference between the requested and returned names; other mismatches should fail the attempt.